Halfway through a long market-research run, an analyst asks for access to one more data source. The developer wants to grant it to this run alone, leaving the shared assistant that other analysts use unchanged.

Claude Managed Agents (beta) allows this with `sessions.update()`. A session is one run that references an agent, the persisted configuration. Calling `sessions.update()` changes `tools` or `mcp_servers` (the MCP servers available) on one running session without touching the agent object. Updating the agent with `POST /v1/agents/{id}` would miss the goal, because running sessions keep their pinned version and new sessions would get the change.

One field works differently. `vault_ids`, the vaults attached to a session, can be attached only at session create. If the new data source depends on a vault, that vault has to have been passed in `sessions.create()`; otherwise the developer starts a new session with it.